Someone building a crop advisory service for farmers has seen a property in a Claude API reply that appears nowhere in the reference. His Go code only touches typed fields like `message.Content`, and he is thinking of putting a small proxy in front of the API to capture replies.

With the Anthropic Go SDK, no proxy is needed. Undocumented response properties are reached by reading raw JSON as a string from the response struct, for instance the `message` value that `client.Messages.New()` returns. Three calls cover the cases:

```go
message.JSON.ExtraFields["my_field"].Raw() // a property the struct doesn't define
message.JSON.ID.Raw()                      // a property the struct defines
message.RawJSON()                          // the whole response
```

Each gives JSON text, so the advisory service decodes it however it likes. Because his property has no struct field, the first form fits, with the real property name replacing `my_field`.